**Sessions and scheduled deployments compared: where `async_tools` lives**

Claude Managed Agents accepts the `async_tools` field in two places. Set to `{"type": "enabled"}`, it lets an agent continue working while tool calls are running. The rules for changing it differ by place.

| | Session | Scheduled deployment |
|---|---|---|
| Accepted on create | Yes | Yes |
| Accepted on update | No | Yes |
| When a change applies | It cannot be changed | From the next run |
| When models are checked for support | At creation with async tools enabled | When the field is turned on, and when the agent is changed while it is on |

The two columns fit together because of copying. Each run of a scheduled deployment has its own session, and that session takes a copy of the deployment's value. Once copied, the value follows the session rule and is fixed. Flipping the deployment to enabled at noon therefore leaves a run that began at 11:50 unchanged.

The second check moment is easy to overlook. A deployment that passed the model check when async tools were switched on faces the same check again if its agent is swapped later.

For client code, the practical result is that two sessions from one deployment may have different settings. The code that answers their tool calls did not create them, so it should read `async_tools` from each session response and not assume the deployment's present value. All session responses carry the field, apart from those sent by a self-hosted Claude Managed Agents server, which omits it.

For a session made directly in the Python SDK, the value goes into `client.beta.sessions.create(agent=AGENT_ID, environment_id=ENVIRONMENT_ID, async_tools={"type": "enabled"})`.